**When `autoCompactWindow` changes nothing**

`autoCompactWindow`, the Claude Code subagent frontmatter field (v2.1.296 or later) for compacting one subagent earlier, can produce no change even with a value of `100000` or more. There are two causes to check. First, the value may not be below the auto-compact window the subagent would otherwise inherit, and compacting earlier requires a number under that window. Second, the whole session may be running as this subagent through `--agent` or the `agent` setting, where the field has no effect.